**Rules on setting a session's budget**

A session budget in Claude Managed Agents (beta) is subject to three rules about when and how it can be set, and breaking any of them returns a 400 error. The new value must be above the session's consumed list cost, so a value equal to it or below it fails. A session created without a budget cannot have one added. A session whose budget was removed cannot have one added back. The consumed figure is reported in `usage.list_cost`.